Three Claude Console actions open a manual deployment of an MCP tunnel (research preview on Claude Platform): creating the tunnel, getting its tunnel token, and noting the domain on its detail page. With `setup.enabled` true, Anthropic's Helm chart would take the domain from the Secret and pass it as a `-tunnel-domain` flag. With `setup.enabled` false, the recorded domain must be written into `values.yaml` under `gateway.config.tunnel_domain`:

```yaml
setup:
  enabled: false
gateway:
  config:
    tunnel_domain: YOUR_TUNNEL_DOMAIN_HERE
```